**Reference: tools in the Melio plugin for Claude**

The Melio plugin, listed on the Claude marketplace at claude.com/marketplace/plugins/melio, connects Claude to a user's Melio account. Through it, users reach their financial data, review what is due, and set up bills for secure payment in Melio. It provides eleven tools, and every name begins with `melio_`. Sorted by the word that follows that prefix, they are:

- **ap:** `melio_ap_query`, `melio_ap_show`
- **bills:** `melio_bills_manage`, `melio_bills_upload`
- **delivery:** `melio_delivery_methods_manage`
- **knowledge:** `melio_knowledge_base`
- **organizations:** `melio_organizations`
- **payments:** `melio_payments_pay`, `melio_payments_pay_batch`, `melio_payments_review`
- **vendors:** `melio_vendors_manage`

The payments group is the largest, with three tools. The ap and bills groups have two each, and the other four groups have one each.

**Finding records.** The marketplace listing names four ways to look up bills and payments: by vendor, by amount, by status, and by date. Users can also see totals for whatever time period they pick. Answers are displayed as cards inside the chat.

**Entering records.** A bill can be created from a vendor invoice uploaded in either of two forms, PDF or image. Users can also skip the upload and add or update bills directly in the conversation, and the same holds for vendors, which can be added or updated in the chat.